Marta maintains an integration used by several teams, and those teams sign in to the data warehouse with different kinds of credentials. She wonders whether her code must announce which kind it is sending each time.

For the Snowflake SQL API v2, the reference in the snowflake-api skill of Anthropic's claude-tag-plugins repository describes a header for this purpose, with three possible values:

```
Authorization: Bearer ${SNOWFLAKE_TOKEN}
X-Snowflake-Authorization-Token-Type: KEYPAIR_JWT | OAUTH | PROGRAMMATIC_ACCESS_TOKEN
```

A request that uses the header sends one of `KEYPAIR_JWT`, `OAUTH` or `PROGRAMMATIC_ACCESS_TOKEN`. The header is optional: when it is omitted, Snowflake infers the type from the token itself. Marta can therefore set it when she knows the token type, or leave it out and send only the bearer token in `Authorization`, which is still required on every request.